**Case study pages in a Claude-built portfolio**

A case study page is a detailed expansion of one portfolio project, which Claude can create in response to a follow-up prompt. The page can cover the problem, the research phase, the design process, iterations, the challenges faced and how they were solved, and measurable impact. It can also include areas for wireframes, user feedback and lessons learned. It suits a deep dive into the person's most important work.